**One typo, two different symptoms**

A help-desk technician at a university, Kofi, gets two tickets about Claude Desktop. One machine shows a configuration error at launch. The other shows no error but opens in standard mode. Both received `bedrok` where `bedrock` was intended.

In Claude Desktop on 3P (third-party mode), the effect of a misspelt `inferenceProvider`, the key that selects the inference backend, depends on where the value came from:

- From a machine-wide MDM (device management) profile, it still asks for third-party mode, which then shows a configuration error.
- From the local configuration file, or from Windows policy under `HKCU`, it reads as unset. An unset key means standard mode unless another key, such as `bootstrapUrl`, asks for third-party mode.

Kofi corrects the value to `bedrock` in both places.